Players often paste license keys into a game studio's support bot, which is built on the Claude API. The bot sends each message as typed, and a save routine masks the keys whenever a session is written to disk. Resumed sessions therefore replay a history that differs from what Claude saw.

That ordering works against preserved thinking. On replay, the API checks that the conversation before each `thinking` block is unchanged, so masking a turn that was already sent counts as an edit. Removing a secret afterwards also calls for deleting every `thinking` and `redacted_thinking` block that follows it, since they may repeat it.

A harness that redacts as a matter of routine should do it before the first send. The studio moves the masking step ahead of the API call, so the stored message and the sent message match from the start.